A log-analysis bot on Claude Haiku 5.5 feeds fresh server output into one long conversation. The developer turned on automatic summarizing of old history, kept its settings as they came, and still sees some requests billed at a higher rate.

The explanation lies in two thresholds. Compaction at a token threshold on the Messages API has a default trigger of 150,000 tokens, while Claude Haiku 5.5 applies long context prices to prompts over 100,000 tokens. The conversation passes the pricing line well before it gets summarized. In Anthropic's sessions of 45 requests, each adding 10,000 tokens, the default trigger left 15 of the 45 replies and all 3 summaries with prompts over 100,000 tokens. Lowering the trigger addresses it: at 90,000 tokens, the largest prompt in the same test held 97,269 tokens.